Adding `include_inherited=true` to the workspace rate limits list request is the preparatory step before a workspace's first override on a group. In Claude's Rate Limits API (Admin API), the default listing at `/v1/organizations/workspaces/{workspace_id}/rate_limits` leaves out any rate limit group without an override, which is a limit stored on the workspace. With the parameter, the response returns the groups that limits can be set for, each with the `rate_limit_id` that the update path requires. Setting the limits themselves isn't possible on Claude Platform on AWS.